**Listing only certain kinds of events from an Amazon Bedrock session**

A client may want just the user's messages or just the agent's tool calls from a Managed Agents session on Amazon Bedrock. The beta List Events endpoint returns all event types unless told otherwise, and the query parameter that narrows them is `types[]`. Fill it with the strings found in each event's `type` field, such as `agent.tool_use` or `user.message`. Two values carry a risk: where the service lacks MCP elicitation support, `user.mcp_elicitation_response` or `agent.mcp_elicitation` causes a 400 error, and the fix is to repeat the request with those removed.